Customers of a no-code agent builder will get a slider that sets how much the planning model may write per consult. The developer needs to know which values the slider can safely offer.

The setting behind it is `max_tokens` on the definition of the advisor tool (`advisor_20260301`, beta, Messages API), the tool through which an executor model consults a stronger advisor model. It has limits at both ends. The smallest allowed value is 1024. A value above the advisor model's own output cap makes the API return a 400 error, so the slider's top end has to follow whichever advisor model is selected.

The lowest setting looks like this in Python:

```python
tools = [
    {
        "type": "advisor_20260301",
        "name": "advisor",
        "model": "claude-opus-5-6",
        "max_tokens": 1024,
    }
]
```

A better default is 2048, the recommended starting point. In Anthropic's hard reasoning benchmark, 1024 truncated around 10 percent of calls.